**I inherited a Claude Tag block entry that lists two path patterns on a host we don't need. Leave it or widen it?**

Widen it: block the whole host when you can. A partial block is less dependable, because the service might offer the same action through another method or path. It also makes Agent Proxy decrypt requests to the rest of the host, so some tools can fail. This Python SDK call to the beta Claude Tag API (Claude Enterprise only) covers every port, method and path, provided the entry isn't read-only:

```python
client = anthropic.Anthropic()

domain = client.beta.organization.claude_tag.bundles.domains.update(
    "apr_01Tk7mWb4XcQ9dF2yLs8Vn3e",
    bundle_id="capp_011CZkZjLP1cWxj5EtMmdgbq",
    match={"ports": None, "methods": None, "path_patterns": None},
    action={"type": "block"},
)
```